**I ran `claude plugin tag` and assumed the tag would show up on our remote, but it isn't there. Did it fail?**

Probably not. Claude Code's `claude plugin tag` pushes only when you pass `--push`. Without pushing, it creates the tag and prints the push command for you to run yourself.

To create and push in one step, add the flag:

```bash
claude plugin tag plugins/formatter --push
```

The tag goes to the remote named by `--remote <name>`, which defaults to `origin`, and a successful push prints `Pushed to origin`.

If you did pass `--push` and the push failed, the command exits with an error but the tag is still created locally. In that case the tag exists in your checkout and only the push remains to be done.